After twelve years running restaurant kitchens, Tomás has an idea for an ordering app. He has never programmed, and he doubts that he could ever afford a large engineering staff. He wonders whether someone like him can realistically start a software company and keep it small.

"The Founder's Playbook: Building an AI-Native Startup," published on claude.com, makes two claims that speak to his doubts. According to the guide, founders who have never written any code are now shipping production applications, meaning live software for real users. It also says that "the lean 10-person unicorn has gone from scrappy underdog story to deliberate plan of action." A unicorn is a startup with a very high valuation, so the claim is that founders now plan on purpose to build one with about ten people. The guide ties both claims to its premise that AI is reshaping how startups are built.